After her company's enrollment finished, an identity engineer named Farah needs to force single sign-on (SSO) for one email domain and doesn't know where the setting now lives.

With Claude centralized management, in beta on Enterprise plans, these controls sit in the parent organization's console at admin.claude.com, where parent owners and admins manage them for the whole company. SSO and Require SSO, which cover sign-in on verified domains for both Claude and Console, are on the Identity providers and Domains pages. Require SSO is set per domain, so Farah sets it for the domain she cares about. Directory sync (SCIM), which provisions users and groups from the identity provider, is on Identity providers. The Domains page also holds domain verification for the email domains users sign in with, and connector domain restriction, which limits connectors on those domains to accounts in the enterprise.